# Finding and Downloading Voicemail in the Zoom Phone API

The Zoom plugin, a partner-built Claude plugin in Anthropic's GitHub repository anthropics/knowledge-work-plugins, includes a rest-api skill with an endpoint inventory for Zoom Phone. That inventory mirrors Zoom's official API Hub OpenAPI document and groups operations by tag, a label that collects related endpoints. The Voicemails tag holds 7 operations: listing a user's voicemails, listing the account's voicemails, getting voicemail details from a call log, getting details by voicemail ID, downloading, deleting, and updating read status. Every path is appended to the base URL `https://api.zoom.us/v2`.

Two of the operations return lists, and they differ in reach. `GET /phone/users/{userId}/voice_mails`, whose operation ID (its name in the OpenAPI document) is `phoneUserVoiceMails`, gets the voicemails of a single user. `GET /phone/voice_mails`, operation ID `accountVoiceMails`, gets the voicemails of the account and has no user in its path.

A third route begins from a call log entry. `GET /phone/users/{userId}/call_logs/{id}/voice_mail` gets a user's voicemail details from a call log, under the operation ID `getVoicemailDetailsByCallIdOrCallLogId`. This path ends in the singular `voice_mail`, while both list paths end in the plural `voice_mails`.

Downloading has a path of its own:

```
GET https://api.zoom.us/v2/phone/voice_mails/download/{fileId}
```

Its operation ID is `phoneDownloadVoicemailFile`. The parameter in this path is a file ID, not the voicemail ID used to get details, delete a voicemail or update its read status.

Zoom defines scope names per operation, often with granular names, so the inventory advises checking each operation's API Hub page for the exact scopes before implementation.